Several failures of a request to delete a Claude Tag Bundle credential share one HTTP status: three endpoint-specific codes use 400 and five use 403. A client distinguishes them by reading the code in the response body, at `error.details.error_code`. Error handling for the Claude API's beta Delete Bundle Credential endpoint should also allow for the API's general HTTP errors, which any method can produce.